Scrolling through a long list of public connectors in the Claude Console, a developer at a wedding-photography studio cannot find the private link to the gallery-delivery server that she created this morning.

Looking further down will not help. When you set up a Claude Managed Agents session and open the **MCP server** dropdown, MCP tunnels appear at the top, above the public connector catalog. An MCP tunnel on Claude Platform, currently a research preview, connects a workspace to private Model Context Protocol (MCP) servers.

The dropdown lists tunnels that meet two conditions, which gives her two things to check. The tunnel must belong to the session's workspace, so she confirms that the session was created in the same workspace as the tunnel. It must also have at least one active certificate, so she confirms that its CA certificate is registered and active.